A 3D-printing shop wants its agent's shell commands and file operations to run on the workstation that holds its slicing software. The developer has begun sketching a custom loop to execute each tool call and send back the output.

Claude Managed Agents (beta, header `managed-agents-2026-04-01`) offers prebuilt workers that drive a `self_hosted` environment. They come with `ant beta:worker` CLI flags, environment variables, filesystem paths and SDK helper options.

They matter because of a duty specific to this environment type. In sessions with `self_hosted` environments only, the integration is responsible for providing `agent_toolset` results through `user.tool_result` events. The SDK helpers and the CLI do this automatically, so the shop can use a prebuilt worker through either route and drop the hand-written loop.